On a screen-share, the developer of a caregiver medication log is guiding her non-technical co-founder to the place where patient-data handling gets switched on for their Claude API organization.

They're looking for the **HIPAA compliance** card, the starting point for self-serve HIPAA readiness, which lets an organization process protected health information under Anthropic's standard Business Associate Agreement (BAA). To reach it:

1. Sign in to the Claude Console as an organization admin with the HIPAA management permission.
2. Open the Data privacy page at `platform.claude.com/data-controls/privacy`. If that address opens a different page, the card is on that page.
3. If no card shows and there is a dropdown menu at the top, select **Organization**.

Someone who can't open the page or find the option should ask an organization admin to do it. Enabling is permanent, and an administrator can't disable it later.